**The Code tab's own copy of Claude Code**

The **Code** tab in Claude Desktop runs local sessions on its own copy of Claude Code, and that copy has its own version number. The desktop app takes care of downloading and updating it. As a result, it can be on a different version from the `claude` command in your terminal, and an update to either one leaves the other unchanged. For a newer version in local sessions, update Claude Desktop first and start a new session afterward.